**I can't find "Vertex AI" under the name I expected, and I see two "Claude Models on Google Cloud" entries. Which one is mine?**

If you use Claude on Google Cloud Vertex AI, yours is "Claude Models on Google Cloud (Google managed)". That is the name Anthropic's docs give to Claude on Vertex AI.

The other entry, "Claude Models on Google Cloud (Anthropic managed)", is a separate offering, and its feature availability is described apart from Vertex AI's. The words in parentheses are the only difference between the names, so read them carefully. A Vertex AI fact, such as web fetch being unsupported there, describes the Google managed offering and shouldn't be assumed for the Anthropic managed one.